**Q: Citation format for asset-comps reports?**

Inline markdown links. The asset-comps writing style guide in Anthropic's anthropics/life-sciences repository tells Claude to cite factual claims by making the words of the claim itself the link text, with the address of the supporting document as the target:

```markdown
[descriptive claim text](source_url)
```

One of the guide's own examples links a drug's result against placebo to its PubMed record, where `<PMID>` stands for the PubMed ID:

```markdown
[Drug] achieved [X% responder rate vs Y% on placebo](https://pubmed.ncbi.nlm.nih.gov/<PMID>/)
```

In that example, the linked words carry the efficacy claim and its comparator, while the drug's name sits outside the link.